An open-source contributor complains that bot reviews are walls of text, and that after a round of fixes she loses track of which points she has handled. The project's maintainer wants formatting rules that solve both problems.

The `review-pr-ci` command in Anthropic's claude-cookbooks repository includes guidelines for the reviews it posts to GitHub. They say to keep the summary and actionable feedback visible, outside collapsed sections. Detailed analysis goes into the collapsed "Detailed Review" block, and the stated reason is to reduce noise. Actionable feedback, the list of specific items that need attention, uses checkboxes so authors can track what they have addressed. The command's template shows the format:

```markdown
- [ ] `file.py:42` - Description of issue or required change
- [ ] General: Description of non-file-specific feedback
```

One form points at a file and line, and the other covers feedback that isn't tied to a file.